**Q: Who can see the deck I made in Claude? I'd like my manager to leave feedback but not change anything.**

Only you can see it for now, because Claude artifacts (standalone outputs such as designs, decks and docs) are private until you share them. For designs, decks and docs, which are paid-plan features, add people by name or email and choose what each person can do: view, comment or edit. Comment access fits your manager. Docs offer only view and edit, but a deck has all three levels. You can also share a link with everyone in your organization.

Your manager needs a Claude account, as does anyone you share an artifact with. Sharing settings are changed on desktop or web.